Using Remote Control to view or steer local Claude Code sessions takes an extra change for some members after their organization starts requiring a verified device through Trusted Devices, the beta announced June 25, 2026 for Team and Enterprise plans. Two settings conflict with Remote Control under that requirement, and whichever of them a member has set must be unset: `DISABLE_TELEMETRY` or `DO_NOT_TRACK`.